During code review on a film-festival scheduling tool, one engineer proposes deleting the line `thinking: { type: "adaptive" }` from the TypeScript request as clutter. Another worries that Claude would stop reasoning about venue clashes. The answer depends on which model the Claude API request names.

For Claude Opus 5.6, Claude Sonnet 5.6, Claude Opus 5.5 and Claude Opus 5, a request without `thinking` is equivalent to one that sends `{ type: "adaptive" }`. Adaptive thinking, the mode with no fixed token budget, runs either way, so the deletion changes nothing. On Opus 4.8 and Opus 4.7, omitting the field meant no thinking at all.

If the scheduler only ever calls Claude Opus 5.6, the line can go. If some requests still go to Opus 4.8 or Opus 4.7 and should reason before answering, the explicit line has to stay.